Millennium's internal AI lab is where the alternative investment management firm pressure tests Anthropic's latest Claude models. As Anthropic described it in August 2026, the lab tries those models against ambitious use cases. It is also the lab in which Millennium's risk experts and Anthropic's teams were building a digital risk analyst with Claude.